`phone:read:list_fax_log` is a Zoom Phone granular OAuth scope attached to three Fax endpoints, though not in the same forms. The Zoom plugin's scopes reference in anthropics/knowledge-work-plugins lists all three forms below for "Get extension's fax logs". For "Get account's fax logs" and "Get fax log details" it lists only the `:admin` and `:master` forms, with no unsuffixed version.

```
phone:read:list_fax_log
phone:read:list_fax_log:admin
phone:read:list_fax_log:master
```